**Annotated trace: where the tokens go in a bash debugging session on Claude Opus 5.6**

This trace follows an agent on the Claude API as it investigates a failing build, and notes what becomes billable at each point.

**First request.** Besides the developer's message, two items add tokens. One is the `tools` parameter, which holds tool names, descriptions and schemas. The other is a special system prompt that the API inserts automatically to enable tool use.

**First response.** It contains a `tool_use` content block. Blocks of this type add tokens in responses, and again in any later request that includes them.

**Second request.** It carries a `tool_result` content block, the fourth source of tool use tokens. The build command printed warnings to stdout and a stack trace to stderr. With the bash tool, command output and error messages consume tokens beyond the tool's fixed definition.

**Later requests.** The agent reads a large generated source file, and large file contents consume tokens as well. The prompt reaches 400,000 tokens.

**Rate at that size.** Opus 5.6 base input is still $4 per million tokens. Claude Mythos Preview and Claude 4.6 and later models, apart from Claude Haiku 5.5, price the entire 1M token context window at standard rates, and prompt caching and batch discounts apply normally across it. A longer prompt costs more on Opus 5.6 only because it has more tokens.

**The bill.** It adds total input tokens to generated output tokens. A third component arises only from server-side tools, which can carry usage-based charges, such as web search's fee for each search performed. Client-side tools are priced like any other Claude API request.